**Q: We're scripting changes to our Zoom webhook configuration, and a separate dashboard only needs to display it. What permissions does each side need?**

Two scopes cover this, according to the Zoom plugin's webhooks subscriptions reference in `partner-built/zoom-plugin` of Anthropic's knowledge-work-plugins repository. A scope is the permission required for a given operation. Viewing Zoom webhook settings requires `webhook:read:admin`, which fits your dashboard. Modifying webhook settings requires `webhook:write:admin`, which your script needs to make its changes. The same reference shows `GET /webhooks/options` for retrieving a subscription and `PATCH /webhooks/options` for updating one.